**Q: What should I walk away with once `/claude-api build-eval` hands over the eval for my Claude app?**

The handover closes with a summary of two things: where each piece of the eval lives, and what the baseline score was. The pieces are the input examples you reviewed, the grading method you validated, the runner script that calls your app on each input, and the results under `.claude/hillclimb/<flow>/`. The baseline is the score from a full run against the model you care about. For per-case detail, open `.claude/hillclimb/<flow>/report.html`, which is the main deliverable. The chat message itself stays short, usually the report path plus a one-line headline of the form "baseline scores X on N cases".